**Q: A colleague told me that setting Claude Science to Auto means Claude just does whatever it wants with zero checks. True?**

That's not accurate. **Auto** is one of the two options of the permission setting in the Claude Science message box, the control for how independently Claude works. On Auto, Claude doesn't stop to ask you about each step; it keeps going. Checks still exist, though: automated safety checks run before Claude takes most actions. Note that this covers most actions, not every one. If you'd prefer Claude to ask before it uses new tools or opens new sites, pick the other option, **Manual**. You can switch at any point, and the choice holds for the whole conversation.